Citations from the Claude API's web search tool must be included, pointing to the original source, whenever API outputs are displayed directly to end users. Each citation is a `web_search_result_location` object with the source's `url` and `title`. A different rule covers outputs that you modify before display, which includes reprocessing them or combining them with your own material. In that case, display citations as appropriate based on consultation with your legal team.